**I inherited a dozen organization webhook endpoints and no notes. Can I query which ones already use our encryption key?**

The API can't tell you. No field on an organization webhook endpoint (beta, Claude API) shows whether Anthropic's key or your customer-managed encryption key protects a value.

The answer depends on history. With the key in effect on your default workspace, creating an endpoint encrypts its `name`, `description`, and signing secret, any update encrypts `name` and `description`, and replacing the secret encrypts the secret. Values untouched since before the key took effect remain under Anthropic's key.

Lacking that history, update each endpoint and replace its secret to put those values under your key. Update your receiver right away, because the old secret stops working immediately.